**How to Attach a Compose Host to an MCP Tunnel Created in the Claude Console**

Suppose an administrator prefers to create the tunnel in the Claude Console and have a Docker Compose host join it. MCP tunnels on Claude Platform (research preview) support this with programmatic access, where the stack's setup component authenticates through Workload Identity Federation.

**1. Create the tunnel with federation enabled.** Turn on **Set up programmatic access** while creating it. Write down the tunnel ID (`tnl_...`), the federation rule ID (`fdrl_...`) and the organization ID. The alternative route, in which setup creates the tunnel, has you make the rule yourself at `platform.claude.com/keys/workload-identity`.

**2. Export the identifiers.**

```bash
export TUNNEL_ID=tnl_...
export ANTHROPIC_FEDERATION_RULE_ID=fdrl_...
export ANTHROPIC_ORGANIZATION_ID=00000000-0000-0000-0000-000000000000
```

`TUNNEL_ID` is the line that matters for attaching. If it is left unset on a fresh deployment, setup creates a new tunnel instead of joining the administrator's.

**3. Name the workspace if needed.** Setup assumes the organization's default workspace. A federation rule scoped to any other workspace calls for one more variable:

```bash
export ANTHROPIC_WORKSPACE_ID=wrkspc_...
```

A tunnel that setup creates automatically lands in whichever workspace setup is using.

**4. Supply an identity token.** Set `ANTHROPIC_IDENTITY_TOKEN` to an OIDC JWT minted by this host's identity provider. Register the issuer and set the rule's subject first, and request the same audience that the rule specifies, since the two must match.

**5. Run setup.**

```bash
docker compose run --rm setup
```